**Reader mail: "Can I strip old reasoning out of my message list?"**

*My Python app on the Claude API holds long planning conversations with `claude-opus-5-6`. The early turns are full of thinking blocks I no longer need. I was going to rewrite those turns before each request. Is there a catch?*

There is one. Changing earlier turns on the client can invalidate the thinking blocks in every later assistant turn, including the recent ones you want to retain. Context editing does the trimming on the server instead, and on models with preserved thinking, server-side context management never invalidates thinking blocks.

The strategy you want is thinking block clearing, which is in beta. Send your messages as they are and request it like this:

```python
import anthropic

client = anthropic.Anthropic()

response = client.beta.messages.create(
    model="claude-opus-5-6",
    max_tokens=16000,
    messages=conversation,
    betas=["context-management-2025-06-27"],
    context_management={
        "edits": [
            {
                "type": "clear_thinking_20251015",
                "keep": {"type": "thinking_turns", "value": 2},
            }
        ]
    },
)
```

The variable `conversation` is your existing list of messages, and the value 2 is the number of recent assistant turns whose thinking stays.

Be deliberate about the `keep` line, since there are three distinct cases. With the strategy and an explicit `keep`, you get the value you wrote. With the strategy and no `keep`, you get `{type: "thinking_turns", value: 1}` on any model. With no `clear_thinking_20251015` strategy at all, the per-model default takes effect, and for Claude Opus 4.5 and later that means all prior thinking is retained. Your model falls in that group, so deleting only the `keep` line does not return you to its default.